# How to triage messages from a Claude Code self-hosted environment

Several Claude Code messages concern a self-hosted environment and its runner. Most of them point to a particular flag or setting, so triage consists of matching the text and then reviewing the right control.

**Step 1. Check for an SSH failure.** `This runner couldn't reach bitbucket.org over SSH` and `could not reach bitbucket.org over SSH` come with a direct fix. The runner's log contains SSH config steps. Follow them yourself, or ask the team that manages the runner to follow them.

**Step 2. Check for a rejected or unreadable setting.** Messages that begin `The runner doesn't allow a setting in` or `The runner can't read` lead to two topics: the `--confine-repo-settings` flag and repository-committed permission rules.

**Step 3. Check for an organization mismatch.** `This session belongs to a different organization than required` is tied to the `forceLoginOrgUUID` setting.

**Step 4. Search the runner's log for a trust message.** A log line containing `This folder is not trusted, so` concerns the `--trust-workspace` flag and MCP servers.

**Step 5. Check for a model access message.** `Not using the self-hosted runner's model access` has two related controls, one a setting and one a flag: `allowNestedModelAccessUnderForceLogin` and `--nested-model-access`.

| Words in the message | Control to review |
| :- | :- |
| `doesn't allow a setting in`, `can't read` | `--confine-repo-settings`, repository-committed permission rules |
| `different organization than required` | `forceLoginOrgUUID` |
| `folder is not trusted` | `--trust-workspace`, MCP servers |
| `runner's model access` | `allowNestedModelAccessUnderForceLogin`, `--nested-model-access` |